Kenji's Windows app for architecture reviews shows everyone's face correctly, but when a colleague presents a drawing from her screen, the panel meant for it stays empty. He had copied his video code and asked the user object for a share canvas.

In the Zoom Video SDK for Windows, share subscription works differently from video subscription. It uses a share action, an `IZoomVideoSDKShareAction` object, and that object must come from the callback, `onUserShareStatusChanged`. The Zoom plugin's guide in anthropics/knowledge-work-plugins flags this and warns that `user->GetShareCanvas()` won't work for a remote share.

```cpp
shareAction->getShareCanvas()->subscribeWithView(hwnd, aspect);  // SDK-rendered
shareAction->getSharePipe()->subscribe(res, delegate);           // raw share data
```

Kenji only needs to display the drawing, so he uses the first line inside the callback. The second line is the alternative for receiving raw share data.